**Q: Is there anything in the Claude marketplace for digging into my Instagram numbers?**

Yes. Instagram Insights – Automations.app is a plugin listed in the Claude marketplace that analyzes Instagram Insights for professional accounts. Instagram Insights is the analytics data about an account's content and audience. According to the listing, the plugin covers three content formats, which are Reels, Stories and carousels. It also covers four measures of performance: reach, engagement, retention and follower growth. The stated scope is professional accounts, so that is the account type it is built to analyze. The plugin works from authorized exports or from data already available in the user's host, and the marketplace page has an "Add to Claude" link for adding it.